**Forcing a fresh sign-in without taking away membership**

Sometimes the goal is to clear a Claude Enterprise member's current access and let them return. Sessions, trusted devices, and OAuth tokens tied to the organization all end, and the person is free to log in again immediately. No single sign-on configuration blocks this. It is unsuitable for keeping anyone out; that takes removal or, where single sign-on is required, a disabled identity provider account. The Admin API calls this signing a member out everywhere, a beta feature at `POST /v1/organizations/users/{user_id}/sign_out`.